**A menu item that isn't there**

Aisha, an office manager, watches a colleague open the "+" menu in a new Claude chat and switch off "Memory." When she opens the same menu, the entry is missing, and she suspects a bug.

The "Memory" option in the "+" menu has one job: it turns memory off for a single chat. It can't turn memory on, and it is hidden in these cases:

- Memory is already off for her account.
- Memory is already off for her organization.
- Her plan doesn't include memory.
- She is in an incognito chat.

If Aisha wants Claude to remember context, the place to look is Settings > Your Claude (Settings > Memory in the older Settings layout), where Generate memory from chats turns memory on for her account. On Team and Enterprise plans, she can't enable it herself if an owner has turned it off for the organization.